**Datasheet: Agent Skills on Claude Platform**

**Feature.** Agent Skills are modular capabilities that extend Claude's functionality.

**Status.** Stable.

**Execution model.** Claude works inside a virtual machine that has a filesystem. A Skill exists there as a directory containing instructions, executable code and reference materials, organized like the onboarding guide a team would prepare for a newcomer. This environment gives Skills capabilities that prompts alone cannot provide.

**Data handling.** Agent Skills are not eligible for zero data retention (ZDR). Skill data is retained according to standard policy.

**Platforms**

| Platform | Availability | Conditions |
| --- | --- | --- |
| Claude API | Stable | None listed |
| Claude Platform on AWS | Stable | None listed |
| Claude Models on Google Cloud (Anthropic managed) | Stable | None listed |
| Microsoft Foundry | Stable | Hosted on Anthropic deployments only; no skill version download endpoint |

The endpoint that Foundry does not support is `GET /v1/skills/{skill_id}/versions/{version}/content`.

**Supported 5-series models, by family**

| Family | Model IDs |
| --- | --- |
| Fable | `claude-fable-5-2`, `claude-fable-5-1`, `claude-fable-5` |
| Mythos | `claude-mythos-5-2`, `claude-mythos-5-1`, `claude-mythos-5` |
| Opus | `claude-opus-5-6`, `claude-opus-5-5`, `claude-opus-5` |
| Sonnet | `claude-sonnet-5-6`, `claude-sonnet-5-5`, `claude-sonnet-5` |
| Haiku | `claude-haiku-5-5` |

`claude-mythos-preview` supports Agent Skills as well. Several 4-series models also do and fall outside this table.

**Reading the sheet.** Status and ZDR eligibility are separate properties: the feature is stable on all four platforms and still falls under standard retention. Among the four, Microsoft Foundry is the one whose availability comes with a hosting condition and an excluded endpoint.